# Runbook: `closed` egress on an install that keeps earlier names

Use this runbook when self-hosted Claude Managed Agents already runs on Kubernetes and the server values file contains `earlierNames: true`. On such an install, the server's Service is `cma-onprem` rather than `cma-server`, which changes one command and one value below. On AKS, meet the requirements for `closed` mode first.

**Warning:** this change permanently deletes every session's `/workspace` files, including those of finished sessions.

1. Look up the server's IP address. A `closed` sandbox has no DNS, so it must be given the address.

   ```bash
   kubectl -n cma-server get svc cma-onprem -o jsonpath='{.spec.clusterIP}'
   ```

2. In `cma-values.yaml`, swap out the entire `egress` block. Put the earlier Service name in `name` and the printed address in `address`.

   ```yaml
   egress:
     mode: closed
     closed:
       hosts:
         - name: cma-onprem.cma-server.svc
           address: 10.96.0.20   # your server's address
     cmaServer:
       pods:
         namespace: cma-server
         matchLabels:
           anthropic.com/role: server
       port: 8400
   ```

3. Wait for running sessions to end, then copy out the files that you need.

4. Follow the step "Remove the sandboxes of earlier sessions" from the egress gateway's install instructions.

5. Apply the values:

   ```bash
   helm upgrade cma kubernetes/chart --namespace cma -f cma-values.yaml --wait
   ```

   A first install skips steps 3 and 4 and runs `helm install` with identical arguments.

6. Hold back real work until three follow-ups are done: check that pings are blocked, keep sandboxes off cluster DNS, and review the other limits of the mode in the documentation that ships in the release archive.

Step 6 matters because `closed` removes internet access without sealing the sandbox. The path to your server stays open, and code that arrives with its own key or token for that server can store data there.